**Why commercial Claude traffic may leave the US**

Traffic from an Anthropic API or Claude Enterprise customer may be sent to a country in Europe, Asia or Australia, or it may go to the US. When there is no agreement to the contrary and the customer has given no other instructions, Anthropic may choose among select countries in those four regions. That behavior is the default traffic routing for Anthropic's commercial products. It does not change where data is kept, since Anthropic stores the data in the US.